**"Only these agents, as before" is not automatic after an upgrade**

With the `coordinator` type, a Claude Managed Agents (beta) agent delegated to the agents on its list and to no others. On `multiagent_20261001` the default is looser: the agent may define helpers of its own, and so may a workflow, the multi-agent program it can run in the background. Restoring the limit for direct delegation takes `subagents.inline_agents: {"type": "disabled"}`. When workflows are enabled, two more items are required: `workflows.inline_agents: {"type": "disabled"}`, and the same agents named in `workflows.predefined_agents`.